Elisa's founder, whose project won a Claude Code hackathon, completed a full backend rewrite in one evening, according to the Code with Claude session description on claude.com. The description gives the reason as the boundaries in the codebase being right. The rewrite is one of the topics of the founder's session on keeping Claude Code architecturally coherent at about 10,000 lines per day.